Consultants at Mei's firm report that the client code label in Claude works differently this week: one was asked for it when creating a project, and another could pick only listed values. Mei, the administrator, wants to know which settings moved.

The label is a project tag key. In the Compliance API feed (`GET /v1/compliance/activities`), each `claude_project_tag_key_updated` activity has an `action`, and four values concern settings:

- `prompt_on_new_projects_updated`: the setting for asking for a value on new projects changed.
- `allow_on_chats_and_sessions_updated`: the setting for allowing the key on chats and sessions changed.
- `require_on_chats_and_sessions_updated`: the setting for requiring the key on chats and sessions changed.
- `allowed_values_changed`: the key was switched between accepting any value and accepting only values from its list.

The action names the setting, and companion fields give the new state. For example, `allowed_values_type` set to `list` would explain the second report.